"APIs vs MCP Routing" is a guide listed in the Complete Use-Case Index of `zoom-general`, the cross-product reference skill in the partner-built Zoom plugin of anthropics/knowledge-work-plugins. Stored at `use-cases/apis-vs-mcp-routing.md`, it helps a developer choose among three routing options for a Zoom integration: API-only, MCP-only, or hybrid. The index says the choice is made using official Zoom criteria.